**Q: Newcomer question: people mention "prompt injection" with computer use. If I run Claude Opus 5.6, what does that look like in practice?**

Prompt injection means that content Claude encounters while working contains commands. During computer use, Claude in some circumstances follows such commands even when they conflict with your instructions. The warning is general to the computer use tool, so treat Claude Opus 5.6 as subject to it. The text might sit on a webpage or inside an image, and it might override what you asked for or lead Claude into mistakes. Anthropic has trained the model to resist these injections, yet you should still isolate Claude from sensitive data and sensitive actions. Withholding account logins and limiting internet access to an allowlist of domains are two ways of doing so.